**`inferenceProvider` and `bootstrapUrl` as an account block in Claude Duet for Mac**

`inferenceProvider` or `bootstrapUrl`, set in a configuration profile, forms half of the combination that blocks all Claude accounts in Claude Duet for Mac. The other half is either `deploymentMode` set to `3p` or `disableDeploymentModeChooser` set to `true`. Two exceptions apply. `bootstrapUrl` doesn't count when `bootstrapEnabled` is `false`, and `deploymentMode` set to `1p` lifts the block. Values count only when the profile enforces them, and sign-in limits apply the next time the app opens. Organizations use the app on Team plans, and on Enterprise plans in the private beta.